**Two questions when a Claude Tag setup looks wrong**

"Where does this setting come from?" and "What did that change touch?" have separate answers in Claude Tag. For the first, use the Claude Tag API, a beta available only to Claude Enterprise organizations, to read what applies in the Slack channel. That read lists every setting along with its origin. For the second, which concerns the settings that a particular change affected, look at the Claude Tag Activity Feed events.